**A colleague told me that when Anthropic launched the monthly API credits for Claude plans, they weren't supposed to show up for everyone on day one. Was she right?**

She was. Anthropic's October 7, 2026 changelog entry announcing monthly Claude Platform API credits for the Max, Ultra, and Team plans ended with the sentence "The credits reach accounts over a few days." The rollout was therefore described as spread across several days. The same entry explained that the credits are claimed by linking a Claude Console organization, in Settings > Billing on Max or Ultra and in Organization settings > Billing on Team.